**When text after tool results ends Claude's turn early**

A 400 error from the Claude API that names a server tool can come from trailing text in a tool reply. It arises when the assistant turn used client tools together with a directly called server tool whose result block has not arrived. Text placed after the client results cuts the turn short, leaving that call unresolved. Whenever a server tool call is still pending, the user message should be made up solely of `tool_result` blocks.